An engineer at a freight-tracking startup switches between two workspaces during the day and worries about pushing agent changes into the wrong one. She wants to see the target before anything happens.

In an interactive terminal, `ant apply` (`ant` CLI 1.30.0 or later) shows a plan and pauses for approval. On her first apply, the plan lists the credentials in use, the host, the organization, and the workspace, followed by the action planned for each file:

```text
± Name                    Plan
+ ./agents/summarizer.md  create

Resources  + 1 to create

Apply these changes? (y)es / (n)o / (d)etails
```

She checks the workspace line, then answers `y` to proceed or `n` to decline. Answering `d` shows more before she decides: every new Claude API resource appears with its fields, and every update appears as a field-by-field diff.